An accessibility-audit agent crawls a client's website for a long time, and its prompt still carries an old rule meant to stop it from going silent: "After every 3 tool calls, summarize progress." The agent now runs on Claude Opus 4.8, and the developer is unsure whether the rule should stay.

Try removing it. Claude Opus 4.8 gives users more regular, higher-quality updates throughout long agentic traces (extended runs of reasoning and tool calls), so scaffolding that forces interim status messages may no longer be needed. If the updates then turn out too long, too short or focused on the wrong things, the remedy is to describe them explicitly in the prompt and provide examples:

```text
Keep each progress update to one sentence naming the pages checked and the issues found.
Example: "Checked the checkout pages; found 2 images without alt text."
```